**Getting a client object for the Claude API in Python**

Before a Python program can send a message to Claude, it needs a client, the object that requests are made on. Creating one takes an import and a constructor call:

```python
import os
from anthropic import Anthropic

client = Anthropic(
    api_key=os.environ.get("ANTHROPIC_API_KEY"),
)
```

The lowercase `anthropic` is the package and the capitalized `Anthropic` is the class being instantiated. Both come from the Anthropic SDK for Python. Passing `api_key` this way repeats the default behavior and is optional.